**Zero patents found, no database connected. Good to go?**

Not on that basis. The `fto-triage` skill in the ip-legal plugin of Anthropic's claude-for-legal repository says that when no patents were identified but no patent database access existed, the next step is a formal search, not a launch decision. Without a database, the analysis is limited to patents and applications that the user named or that came up in conversation. In that situation the memo must carry a statement beginning "No patent database search was run," and it must say that a structured search across the jurisdictions in scope is required before anyone relies on the triage for a launch decision.